**Q: If someone uses Sign in with Claude on my site, I can see whether they pay for Claude, right? I was hoping to show different onboarding depending on their plan.**

No, the plan isn't available to you. With Sign in with Claude, which is in beta, Claude acts as an OpenID Connect provider, and what it passes along concerns identity. Your app receives an ID for the person that is unique to your app, and it can ask for the person's name and email address.

Your app gets no access to their Claude data, their plan, or their billing. Onboarding that depends on a Claude subscription can't be driven by this sign-in, so base it on information you collect yourself.